**I want to hook my personal Microsoft account up to Claude. A friend told me I need an "Entra admin" to approve it. I don't have one of those. Am I stuck?**

No, your friend is describing a different kind of account. The admin setup for Claude's Microsoft 365 connector is for work and school accounts, which require a Microsoft Entra tenant, and it is that tenant's administrator who approves the integration. A personal Microsoft account needs no admin setup at all.

One limit depends on your Claude plan: personal Microsoft accounts aren't shown on Team and Enterprise plans. Anyone on those two plans connects with a work or school account, so the Entra admin setup does apply to them.